**Can someone give me a working curl for reading a memory straight from api.anthropic.com?**

Here is the request for the Claude API's beta Retrieve a Memory endpoint:

```bash
curl https://api.anthropic.com/v1/memory_stores/$MEMORY_STORE_ID/memories/$MEMORY_ID \
    -H 'anthropic-version: 2026-10-21' \
    -H 'anthropic-beta: agent-memory-2026-07-22' \
    -H "Authorization: Bearer $ANTHROPIC_API_KEY"
```

Set three environment variables first. `MEMORY_STORE_ID` holds the `memstore_...` ID of the store, `MEMORY_ID` holds the `mem_...` ID of the memory, and `ANTHROPIC_API_KEY` holds your key, which travels as a bearer token in the `Authorization` header. A 200 response is a `BetaManagedAgentsMemory` object, and it includes the memory's `content` because retrieve operations default to `view=full`.